**Why copied parameters can fail when you switch a thread's model**

Suppose a fallback model answered on your Claude API message thread (beta) and you are content to carry on with it. Reusing the parameters of your original request may get the new request rejected, since the fallback attempt might not have run with the settings you sent. Pick values that model accepts and send no `fallbacks`. In return, the thread is stored immediately and stays on that model. To learn which name to put in `model`, read the `model` field of the response's `fallback_message` entry.